`messages` can contain an empty Claude response, one with no blocks in its `content`, followed by the late result of an async tool call, and the Claude Messages API accepts the request. The trouble shows up in what happens next: Claude might call the `wait` tool, which it uses when it has nothing to do until a result arrives, and not report the result that it was just given. For that reason the application should omit the empty response.